Scripts that pass `--advisor` to Claude Code do not need editing when the advisor tool is switched off, because the flag is still accepted and simply does nothing. Two other things change: `/advisor` can no longer be used, and any `advisorModel` that has been configured is disregarded. All three outcomes come from one environment variable, `CLAUDE_CODE_DISABLE_ADVISOR_TOOL`, with the value `1`.

```json
{
  "env": {
    "CLAUDE_CODE_DISABLE_ADVISOR_TOOL": "1"
  }
}
```